A market research firm has 240,000 open-ended survey answers to tag by theme. The engineer plans one Claude request per answer and would like to hand the whole pile over in a single submission.

Claude's Message Batches API, which processes Messages API requests asynchronously at half the standard price, is the right tool, but one batch has a ceiling: up to 100,000 requests or 256 MB. The 240,000 answers therefore need at least three batches, for example two of 100,000 and one of 40,000.

Size matters as well as count. If every request carries a long prompt, a batch can reach 256 MB with fewer than 100,000 entries in it. The engineer's TypeScript code should cut the list into chunks that respect both limits and call `client.messages.batches.create` once per chunk.